`PostToolUse` hooks lost one ability in cloud scheduled tasks with Claude Code 2.1.323. A `PostToolUse` hook that comes from the user's own settings can no longer replace the plan contained in the result of `ExitPlanMode`. The restriction was listed as a change to cloud scheduled tasks, and it names hooks defined in the user's own settings as the ones affected.